Claude's web search can turn general gift ideas into specific items with prices and availability. The user states the criteria in the request. An example: "For the loose leaf tea sampler and the rechargeable hand warmers on my wife's list, can you search the web to find specific products under $25 that have good reviews? I'd prefer options I can pick up at stores near me this week, but show me online options too in case I need to order."